Supported model IDs for async tools, the stable Claude Messages API feature that lets a slow tool's result arrive after the call was answered as running, are grouped here by family:

- Fable: `claude-fable-5-2`, `claude-fable-5-1`, `claude-fable-5`
- Mythos: `claude-mythos-5-2`, `claude-mythos-5-1`, `claude-mythos-5`
- Opus: `claude-opus-5-6`, `claude-opus-5-5`, `claude-opus-5`, `claude-opus-4-8`
- Sonnet: `claude-sonnet-5-6`, `claude-sonnet-5-5`, `claude-sonnet-5`
- Haiku: `claude-haiku-5-5`

Some platforms offer only part of this set. Claude Platform on AWS, for instance, lists no Mythos model for the feature.